In a desktop research app, plugins finish connecting a few seconds after launch. The first request goes out with three tools, and the second goes out with five. Users of Claude Opus 5.5 see conversations break right at that point.

The cause is preserved thinking on the Claude API. On Claude Opus 5.5, the `signature` of a `thinking` block records the set of `tools` along with the system prompt and earlier messages. If `tools` differs on a later request, the replayed block no longer matches, and the reasoning is dropped or the request fails.

The developer should check whether `tools` is built from live state: connected MCP servers, plugins, permissions or a feature flag. Descriptions and schemas need the same review, because a date rendered into a tool's description changes the tool too. The order of tools in the array is ignored, since tools are compared as a name-keyed set.